**Refactoring Claude calls in Ruby from plain hashes to the typed class. Does anything in the thinking config get renamed?**

One field does: the display setting, which controls the text that Claude's thinking blocks hold. A plain Ruby hash takes `display:`, as in this `thinking` value for a Messages API request:

```ruby
{type: "adaptive", display: "omitted"}
```

The typed Ruby class spells the same field `display_`, with a trailing underscore. Add the underscore when you move to the class, and leave it off wherever you keep a hash.

The values are `"summarized"`, `"omitted"`, `"updates"` (beta header `thinking-display-updates-2026-08-18`), and `"titles"` (beta header `thinking-display-titles-2026-12-01`). The field returns a 400 error when the thinking type is `"disabled"` or `"between_tools"`.